**Finish setup** provides the file and commands that a platform hands to its customer for the customer's bucket in Enterprise Frontier Safeguards (EFS) on Claude Platform. A fresh set is needed in one repair case: the bucket's activation is refused after the platform deleted the customer's user profile. The platform deletes the bucket's registration and registers the customer's bucket again, this time with their current user profile and a new bucket name. The customer then receives the new file and commands.